All green: that is what the status board at a moving-company quoting tool shows for its Access Transparency check, since the board looks only at the exit code. Buried in the summary, though, are a few events labeled Not logged.

`axt-verify`, the verifier for Anthropic's beta transparency log, gives that label to events served without `transparency_log_leaf_index`, the field holding an event's position in the log. It reports them and does not fail the run. A missing index is expected in two situations only: while the organization is not enrolled in Access Transparency, or when the event was recorded before the organization's log was created.

An index-less event dated after the log's creation and inside an enrolled period is not expected. The team should review the not-logged list in the run's summary or the `--json` output and check those dates, rather than relying on the exit status alone.